**Q: Our organization has the unified HIPAA configuration applied. Do I still add domains for a Claude Code scheduled task through the Edit cloud environment dialog like everyone else?**

No. With the unified HIPAA configuration applied, neither the default network allowlist nor the normal steps for adding domains to a scheduled task's cloud environment apply to you. Follow the separate procedure called "Network access with the unified HIPAA configuration" instead.

A run that starts a new session uses the change that you make there. Cloud scheduled tasks in Claude Code, formerly called routines, are in research preview, including on Enterprise plans.